Priya's warehouse agent asks her Python code to check stock levels. The lookup is slow, yet her OpenTelemetry trace shows only a blank gap where it ran.

In a Claude Managed Agents session, a custom tool that her own code runs locally gets only the span (timed step) she gives it. She wraps the call herself:

```python
with tracer.start_as_current_span(
    f"run_tool {call.name}",
    attributes={
        "gen_ai.operation.name": "execute_tool",
        "gen_ai.tool.name": call.name,
        "gen_ai.tool.call.id": call.id,
        "anthropic.session.id": session.id,
    },
):
    output = check_stock(**call.input)
```

Here `tracer` is her OpenTelemetry tracer, `call` is the `agent.custom_tool_use` event and `check_stock` is her function. The name and attributes are her choice, but these copy the SDK's convention, so the span lines up with tool-runner spans in dashboards. Alternatively, the `client.beta.sessions.events.tool_runner()` helper runs tools for her and emits `anthropic.custom_tool_use <name>` spans. Claude's tracing is in beta, and attribute names can change between versions.